**One database for lookups, relationships and decisions**

A payments startup keeps its transaction data in MongoDB Atlas. Tomás, a backend developer there, wants an agent that reviews suspicious payments with a human analyst involved, and he would prefer not to add separate systems for search, account relationships and decision logs.

The Claude Cookbook recipe "Fraud Review Agent with MongoDB Atlas and Claude Managed Agents" (June 2026) matches that plan. It gives a Claude Managed Agent MongoDB Atlas in three roles: retrieval engine, graph store and system of record. The recipe shows three credential-safe ways to connect the agent to Atlas. Its example is a human-in-the-loop fraud-review agent, meaning a person takes part in the review, and it writes both its decisions and an append-only audit trail to the same cluster. Tomás can choose one of the three connection methods and adapt the example agent to his data.